**Does every cluster lose a Secret after a token is revoked?**

Only clusters that received a new one do. If you create the connect token Secret yourself for a Helm install of a Claude Enterprise MCP tunnel, the switch adds a fresh Secret, and the earlier one is removed after the Owner revokes the old token. Where a secrets tool supplies the token, the existing Secret stays, holds the new value, and the pods are restarted. Those installs fall outside the step called **Delete any old Secret**.